Does upgrading move traffic onto a separate rate limit? It depends on the model family. Requests that leave Claude Mythos 5.1 or Claude Mythos 5 for the newer version stay within the single combined limit, which Claude Mythos 5.2 shares with them. Requests that leave Claude Fable 5.1 or Claude Fable 5 stop counting against the limit those two share and count against a separate one, the rate limit of Claude Fable 5.2.